**Q: Inputs needed before Report Assembly in the initiating-coverage skill?**

Four earlier work products, all required. Task 5 (Report Assembly) of the initiating-coverage skill, part of the equity-research plugin in Anthropic's financial-services repository, builds the final DOCX report from these:

- Task 1: the company research document, 6,000-8,000 words long
- Task 2: the financial model, with all 6 tabs
- Task 3: the valuation analysis, including a price target and a recommendation
- Task 4: the charts zip file, holding 25-35 charts

The instructions warn in capitals not to start Task 5 unless Tasks 1-4 are all complete.